**Case study: two deny rules that would have vanished**

A team's internal deployment service verifies agent tokens from self-hosted Claude Managed Agents 0.17.0. It has two deny rules. The first blocks one agent by its `sub` claim. The second blocks tokens whose `actor_iss` claim equals the contractor provider's URL, `http://login.example.com`. The upgrade endangers both, and neither failure raises an error.

The first rule breaks because `sub` has a different format in the new release, ending with `/issuers/<tenant>/agent/<agent-id>`, where `<tenant>` is normally `default`. The team rewrites the rule to match `agent_id`. Their service trusts several issuers, so the rule matches `iss` too. If `sub` had been unavoidable, the rule would have had to match the current value as well as the new format.

The second rule breaks indirectly. In an upgrade from 0.17.0 or earlier, the new release doesn't start with an `http://` issuer (only the quickstart's mock sign-in provider is exempt), so the URL must change, and a rule on the old URL then stops applying. The team works in this order:

1. They confirm that each caller's subject is the same at the HTTPS address, keeping the provider and the issuer entry's `name` unchanged.
2. They add `https://login.example.com` to the `actor_iss` rule. They then search the other places that can match an issuer URL: their authorization service's rules and grants, headers filled with `from: creator_issuer`, and `principal.issuer` in callback requests for short-lived tokens.
3. They change the provider's `iss` claim and the running release's `issuer_url` together, because the server refuses all of the provider's tokens while the values differ.
4. They enter the same `issuer_url` in the new release's settings.